Model testing on Claude Platform can climb or descend. Descending means building on Claude Opus 5.6, optimizing prompts, evaluating, and afterward trying a more efficient model or a lower level of effort (the parameter trading intelligence for speed and cost). That path is called capability-first. Climbing means building on Claude Haiku 5.5, testing thoroughly, evaluating, and upgrading only where a specific capability gap makes it necessary. That path is called efficiency-first.